**Putting the repository name and PR number into a custom prompt (Claude Code Action v1.0)**

To fill a custom prompt with details of the current pull request, a Claude Code Action v1.0 workflow writes GitHub context variables inside the `prompt` input:

```yaml
- uses: anthropics/claude-code-action@v1
  with:
    prompt: |
      REPO: ${{ github.repository }}
      PR NUMBER: ${{ github.event.pull_request.number }}

      Analyze this pull request focusing on security vulnerabilities in the changed files.

      Note: The PR branch is already checked out in the current working directory.
```

Workflows on v0.x did the same job with placeholders like `$REPOSITORY`, `$PR_NUMBER` and `$CHANGED_FILES`. The input that held those placeholders, and that `prompt` now replaces, was `override_prompt`.